With nothing to check output quality against, a drop in Claude API spend might be a saving or might be a regression, and no one can say which. A cost audit in that position flags the gap prominently and keeps going. It proposes changes that preserve quality, such as caching, token hygiene and batching, which are called free wins. Changes that exchange cost for intelligence, such as a different model or effort setting, are called tradeoffs, and each one carries the label "needs an eval before applying".